**Q: Surely a message sent mid-tool-run needs some special interrupt type or flag? I don't want to confuse the agent while my deploy is going.**

It's an ordinary `user.message`. With async tools in Claude Managed Agents (beta, header `managed-agents-2026-04-01`), where your client runs a custom tool in the background, one Python helper serves both moments:

```python
def send_message(text: str) -> None:
    client.beta.sessions.events.send(
        session_id,
        events=[{"type": "user.message", "content": [{"type": "text", "text": text}]}],
    )
```

Call `send_message("Deploy main to staging.")` to open the turn. Later, once the deploy has started in the background, call `send_message("While that runs, draft the release note.")`. The two events have the same shape and differ only in their text. `session_id` is the session's `sesn_` ID, and `client` is an `Anthropic()` instance from the Anthropic Python SDK.